**Q: Which reconciling differences do I actually have to book a correction for, according to Anthropic's finance plugin?**

The plugin's reconciliation skill puts them in Category 2, Adjustments Required, which has five types. Unrecorded bank charges include bank fees, wire charges and returned item fees. Unrecorded interest is interest income or expense from a bank or lender. Recording errors cover a wrong amount, a wrong account or duplicates. Missing entries are transactions in one system with no corresponding entry in the other. Classification errors are items recorded correctly but in the wrong account. For all five, the action is to prepare an adjusting journal entry that corrects the general ledger or the subledger.